**`continue: false` and `stopReason` on `TaskCompleted`**

`{"continue": false, "stopReason": "..."}` from a Claude Code `TaskCompleted` hook works differently depending on the trigger. If the event fired at the end of an agent team teammate's turn, the teammate goes idle and the task remains in progress. This holds even when another of your `TaskCompleted` hooks blocks. The `stopReason` text shows up in the teammate's transcript. If the event came from a `TaskUpdate` tool call, Claude Code ignores `continue: false`.